Once a learner has signed their personal AI use policy and worked through the reflection questions in the "Putting It All Together" lesson, a short assessment comes next. Taking it is how the certificate is earned. This order, with the lesson first and the assessment following it, applies to the AI Fluency for Creative Work course on Claude Academy.